A procurement lead reviewing an AI vendor's contract hoped for a simple yes or no. Having told the setup questions that he isn't a lawyer, he worries he has been given a cut-down version of the tool.

The cold-start-interview skill of the ai-governance-legal plugin, in Anthropic's claude-for-legal repository, addresses this directly. It tells Claude to say to non-lawyer users that they can use every feature: research, review, drafting and tracking. One thing that changes is the framing. Outputs come as research for attorney review rather than as verdicts, so instead of "GREEN — sign it," he gets "here's what I found and here are the questions to ask before you sign." The skill's script calls that "more useful than a green light you can't be sure of." Claude is told to give this explanation once and not to repeat it on every output.